Bike couriers in several cities get dispatch notes from a service with Go and Ruby workers, each pinned to an earlier Anthropic SDK for Claude on Amazon Bedrock (`bedrock-runtime`). The team needs to say which courier company each request belongs to without changing versions.

A user profile ID does that, and with an earlier SDK the team adds `user_profile_id` to the request body manually. The option is `extra_body`, with these equivalents:

| Language | Option |
|---|---|
| Go | `option.WithJSONSet()` |
| Ruby | `request_options: {extra_body: {...}}` |
| PHP | `extraBodyParams` |
| Java | `.putAdditionalBodyProperty()` |
| Rust | `.extra_field()` |

Every other body field should be left alone, because the SDK builds the URL from the body's `model` and, for streaming calls, from `stream: true`. Amazon Bedrock doesn't read the `anthropic-user-profile-id` header, so a header is no substitute. Requests for Claude Opus 4.1 and batch inference jobs should omit the ID.